An architect has just set up a second computer and imported the Claude Desktop export from his first one. His projects are there, but his weekly scheduled task has not run and his skills and plugins seem inactive.

This is expected. Claude Desktop v4.23118.0 (2026-11-05) made Import, when the managed key `claudeAiImport` has `enabled`, bring these items from another device's export: attached files, projects and their files, memory, scheduled tasks, saved skills, uploaded plugins, some app preferences and local MCP servers. Import does this once the user confirms that the export is their own.

Tasks, plugins and skills arrive turned off, so he turns on the ones he wants on the new machine. The export itself, made with `exportEnabled`, leaves out sign-ins and the MCP servers' variable values, so those do not come across either.